According to the icd10-cm-skill, which belongs to Anthropic's Claude for Healthcare plugin, uncertain diagnoses stay off an outpatient claim. These are diagnoses worded as "probable", "suspected" or "rule out". The skill says they are never coded in outpatient coding and that the presenting symptom is coded instead. It also excludes conditions that the note mentions only as history and that were not treated at the visit.